The team behind a recipe app connects Claude to a hosted kitchen-data service with dozens of actions. They want one setting to cover nearly all of them, with a single exception, and would rather not write an entry for every action.

With the MCP connector (beta), which links the Messages API to remote Model Context Protocol servers, the `mcp_toolset` entry in `tools` has two optional objects for this job. `default_config` applies to every tool in the set. `configs` holds overrides for individual tools: each key is a tool name, and each value is a configuration object that overrides the defaults.

```json
{
  "type": "mcp_toolset",
  "mcp_server_name": "kitchen-mcp",
  "default_config": {"enabled": true, "defer_loading": false},
  "configs": {
    "convert_units": {"enabled": true, "defer_loading": true}
  }
}
```

Here only `convert_units` has its description withheld from the model at first, and every other tool follows `default_config`.